**Listing a second organization in `allowedAdminConsoleOrgUUIDs`**

`allowedAdminConsoleOrgUUIDs`, a managed setting on a developer's computer, can hold more than the ID of the organization managed in the Enterprise Admin Console. If the company also has a claude.ai or Claude Console organization with server-managed settings, the admin should add that organization's ID too. The timing matters: add it before developers update to Claude Code 2.1.337 or standard Claude Desktop 19.9903.0, since those versions limit the server-managed settings of organizations that aren't listed.